**Q: When Python is writing rows into the sheet, how does datapack-builder want the formulas to find the right cells?**

The datapack-builder skill, in the investment-banking plugin of Anthropic's financial-services repository, recommends storing each row number as the data is written and then using those variables in formulas. Its example computes EBITDA divided by revenue for each year column:

```python
revenue_row = row
write_data_row(ws, row, "Revenue", revenue_values)
row += 1

ebitda_row = row
write_data_row(ws, row, "EBITDA", ebitda_values)
row += 1

margin_row = row
for col in year_columns:
    cell = ws.cell(row=margin_row, column=col)
    cell.value = f"={get_column_letter(col)}{ebitda_row}/{get_column_letter(col)}{revenue_row}"
```

For complex models, the skill recommends a `row_refs` dictionary that maps line item names to row numbers:

```python
row_refs = {
    'revenue': 5,
    'cogs': 6,
    'gross_profit': 7,
    'ebitda': 12
}

margin_formula = f"=B{row_refs['ebitda']}/B{row_refs['revenue']}"
```